A screenplay-feedback service sends its Claude Opus 4.7 requests with `inference_geo: "us"` and no caching. A typical call has 5,000 input tokens and 2,000 output tokens, yet the studio's reserved per-minute throughput on the Claude API shrinks faster than those totals suggest.

The reserved throughput is a Priority Tier commitment, and its burndown rates, meaning how much capacity each token consumes, reflect the relative pricing of each token type. US-only inference (`inference_geo: "us"`) on Claude 4.6 and later models is priced at 1.1x, so each input or output token draws down 1.1 tokens. The typical call uses 5,500 input and 2,200 output tokens of capacity.

Cache reads and cache writes have their own input rates. All other input and output tokens count 1 to 1. Service tiers are legacy, and this accounting concerns only organizations with an existing commitment, since new ones cannot be bought.